**"Hold all findings for the final response"**

"Hold all findings for the final response" is an example of a system prompt line written for earlier models, some of which gave frequent updates while working. On Claude Fable 5.1, which by default writes fewer updates in long tool-calling turns than Claude Fable 5, such a line suppresses narration that users may want. Audit the prompt for instructions of this kind and take them out before adding any request for more updates.